When a workspace exceeds its per-minute token limit on the Claude API, one group of response headers shows the workspace's figures, because that group always follows the tightest limit in force. With no workspace limit applying, the same group reports input and output tokens added together as total tokens remaining. These are the `anthropic-ratelimit-tokens-*` headers: `anthropic-ratelimit-tokens-limit`, `anthropic-ratelimit-tokens-remaining` and `anthropic-ratelimit-tokens-reset`.